The komoot connector for Claude covers more than routes. It also lets Claude find highlights from komoot. The examples given in its Claude marketplace listing are viewpoints, summits, waterfalls, cafés and mountain huts. These highlights are available alongside the hiking, cycling, running and mountain biking routes that the connector can find.